**Getting a CSV or JSON file of accounts on a verified domain**

Turning on single sign-on (SSO) affects people who already have accounts on the company's verified domain, so an organization may want to see which Claude and Claude Console accounts exist there. Those details can be downloaded as either CSV or JSON. The download comes from the Domains section, found at claude.ai/admin-settings/organization in Claude or platform.claude.com/settings/identity in Console, after clicking "Domain memberships".